**Does Anthropic's moderation guide stop at filtering?**

*I took it for a guide to screening things out and nothing more. Our gaming community needs moderation in a broader sense.*

It covers more than that. Anthropic's content moderation use-case guide presents techniques and best practices for using Claude in two areas: content filtering and general content moderation. A community that needs both can work from the same guide.

Content moderation is one of five common use cases for which Anthropic publishes an in-depth production guide. The other four are ticket routing, customer support agents, legal summarization and commerce agents.